A language-school lesson planner reaches Claude through Amazon Bedrock in two ways: worksheets go through `bedrock-runtime` and practice dialogues through `bedrock-mantle`. Its infrastructure script has one line meant to block request-storing models for the whole AWS account:

```bash
aws bedrock put-account-data-retention --mode none --region us-east-1
```

That line handles `bedrock-runtime` only. Each endpoint keeps a retention setting of its own, so the dialogue traffic on `bedrock-mantle` is untouched by it.

To finish this part of zero data retention (ZDR) setup, send the request under "Set account-wide data retention in a specific Region" in AWS's data retention guide, with the mode `none`, and change any project that has its own mode. Do this per region, only in accounts with ZDR and after checking models. Don't change the mode where Claude Fable is served or `allowed_modes` lacks `none`; contact the Anthropic account team, and ask it first about Enterprise Frontier Safeguards setups.